**Worked example: moving a Claude research assistant to Google Cloud Vertex AI**

A team runs an assistant on the first-party Claude API and wants to know what survives a move to Claude on Vertex AI (Google managed). They go through its features one at a time.

The assistant searches the web with `_20260209` dynamic filtering. Vertex AI has web search at GA, but only as the basic `web_search_20250305`, so the filtering is lost. Web fetch is absent from Vertex AI entirely.

It uploads documents through the Files API and analyzes them with code execution. Vertex AI supports neither, and the same holds for Agent Skills in the Messages API and programmatic tool calling. Those four are GA on the Claude API, Claude Platform on AWS and Foundry's Hosted on Anthropic deployments.

It stores conversations as message threads under the beta `message-threads-2026-08-12` and reaches external tools through the MCP connector. Both betas are missing on Vertex AI, as they are on Amazon Bedrock. They exist on the Claude API, Claude Platform on AWS and Microsoft Foundry.

For long sessions it relies on compaction and context editing. These carry over, because both are in beta on Vertex AI just as on the other four platforms.

A nightly job uses Message Batches after calling the Models API. Neither endpoint exists on Vertex AI, and `inference_geo` and the advisor tool are unsupported there too. The team keeps that job on the Claude API, where both endpoints are GA.